**Q: I've built a Qt client on the Zoom Video SDK and now I'm porting it to GTK. The threading approach is the same in both, isn't it? Signals/slots and QMetaObject?**

That approach belongs to Qt. The Qt vs GTK comparison in the Zoom plugin's "SDK Wrappers and GUI Integration" guide, in Anthropic's knowledge-work-plugins repository, lists threading for Qt as signals/slots plus QMetaObject. For GTK it lists the Glib main loop plus idle callbacks, so that is the mechanism your port should move to.

On the Qt side, the guide's video callback updates the UI on the main thread like this:

```cpp
QMetaObject::invokeMethod(m_videoWidget, [this, frame]() {
    m_videoWidget->updateFrame(frame);
}, Qt::QueuedConnection);
```

Code of that kind is what the Glib main loop and idle callbacks replace in a GTK app.